**Q: We switched on `blockReadsOutsideWorkingDirectories` for Claude Desktop Code sessions. So sandboxed shell commands see nothing but the project now, right?**

Not quite. The key limits reads outside the working directories, which are the session's folder plus any roots in `allowedWorkspaceFolders`. Sandboxed shell commands can still read three kinds of location:

* System locations such as `/usr`
* The session's plugin and attachment folders, which become read-only
* The user's git configuration: `~/.gitconfig`, and the `config`, `ignore`, and `attributes` files under `~/.config/git`

Pay attention to the git configuration files, because they can themselves hold credentials, such as a token in a remote URL. The key requires Claude Desktop 1.46388.1 or later and takes effect only in sessions that run Claude Code v2.1.257 or later.